**Creating an `admin`-role service account (Claude API, beta)**

Setting `organization_role` to `"admin"` on `POST /v1/organizations/service_accounts` creates an `admin`-role service account, a named non-human workload identity in a Claude API organization. This case may require an interactive credential. Two kinds count as interactive: a user OAuth token and a Console session.

```json
{
  "name": "ci-deploy-bot",
  "organization_role": "admin"
}
```

The beta endpoint does not accept Admin API keys for either role, and `developer` is the role assigned when the parameter is omitted.